Claude Max subscriptions are often more predictable than API costs for regular Claude Code usage, according to a tip in Kashyap Coimbatore Murali's Claude Code ROI guide. His reasoning is that individual developers can't control API optimizations such as prompt caching, which makes a subscription simpler for daily development work. The guide lists two Max tiers, Claude Max 5x at $100/month and Claude Max 20x at $200/month, whereas API usage is billed per token.